`get_current_datetime` is the example tool in the Claude Academy course on Claude with Amazon Bedrock. It supplies the exact current time, a piece of real-time information that Claude does not have access to on its own. In the course's run, the server executed the tool and sent back a tool result of "2025-04-03 12:54:00" with status "success". Claude turned that into a natural reply: "The current date and time is 2025-04-03, 12:54:00."